**Q: What exactly is the Agent SDK series in the Claude Cookbook? I assumed it was TypeScript sample apps like the demos repo.**

It's a different kind of resource. The Claude Cookbook's Agent SDK series is a sequence of recipes, and each recipe is a Python notebook. The sequence begins with a simple research agent and advances to sophisticated multi-agent systems. For complete, runnable Claude Agent SDK applications, including the minimal TypeScript Hello World project, look in the `claude-agent-sdk-demos` repository on GitHub. Pick the Cookbook series when you want guided Python material that grows in complexity, and pick the demos repository when you want a project to clone.